To roll self-hosted Claude Managed Agents back to 0.18.0 or earlier without restoring a backup, the old release has to accept your database. A single dynamic workflow run by an agent, failed or not, makes it refuse. So does any moment when every server carried `skills.store` simultaneously, and deleting the setting afterward doesn't help. If no agent has begun such a run yet, block the first one now by changing `workflows.enabled` to `false`.